**Migration checklist: porting advisor code from the Messages API to a Managed Agents session**

Teams that already use the advisor server tool on the Messages API can get mid-turn guidance from an advisor model in Claude Managed Agents too (beta, header `managed-agents-2026-04-01`; advisor models are unavailable on Amazon Bedrock). Configuration and delivery differ, so work through these items.

1. **Drop three options.** The Managed Agents `advisor` setting has no `max_uses`, `max_tokens`, or `caching` field. The ported configuration looks like this:

   ```json
   {
     "multiagent": {
       "type": "multiagent_20261001",
       "advisor": { "type": "enabled", "model": "claude-opus-5-6" }
     }
   }
   ```

2. **Replace the result parser.** Code that looks for `advisor_tool_result` blocks has nothing to find, because advice travels through thread events. For each consultation, the platform spawns a thread called `anthropic.advisor`, which terminates itself once the consultation completes. The primary thread gets the advice as an `agent.thread_message_received` event.

3. **Match on the right field.** Thread lifecycle events hold the reserved name in `agent_name`. The advice event holds it in `from_agent_name`.

4. **Remove tool-call detection.** A consultation produces no `agent.tool_use` events. The session's stream also has no `agent.thread_message_sent` event for it, since the platform composes the consultation input and the agent does not send it. The advice does appear as `agent.thread_message_sent` when you list the advisor thread's own events.

5. **Keep your result-variant logic.** The split between plaintext and redacted results carries over, and the advisor model's policy decides it. Claude Opus 4.8 delivers text that a client can read. With `claude-opus-5-6`, as configured above, every client surface shows `[{"type": "redacted"}]`, while the agent reads the complete advice on the server. Before you switch advisors to get readable output, check the compatibility table, because some agent models pair only with redacted-result advisors.